The `require-tests-run` example rule in Anthropic's hookify plugin is a markdown file with two parts. At the top is YAML frontmatter, the block of settings between two `---` lines, which gives the rule's name, its enabled state, its event and its action, and then a `conditions` list:

```yaml
---
name: require-tests-run
enabled: false
event: stop
action: block
conditions:
  - field: transcript
    operator: not_contains
    pattern: npm test|pytest|cargo test
---
```

Everything below the closing `---` is the markdown body, and that text is the message shown when the rule matches.